BlackLine Systems appears on the Claude Marketplace under the category label "Agentic finance & accounting platform" and is marked as powered by Claude. Its listing carries the tagline "Audit-ready AI for every finance and accounting process, from close to cash." The entry is aimed at finance and accounting teams and covers work such as the financial close and invoice-to-cash operations.